A request such as "Remind me to call the dentist tomorrow at 2 PM" works well because it names the task, the day and the time. Three habits produce better outcomes of this kind: saying exactly what you want, supplying details like dates, times and places, and checking the content before you send or save it. The phrasing can be as casual as ordinary conversation. These are the usage guidelines for Claude's connection to iOS apps in the Claude iOS app, which is supported on all Claude plans.